A farm management app describes fields, crops, sprays and harvests in tools with `strict: true`. Each tool looks modest, with a few optional parameters, some values that accept two types, and objects nested inside objects. Depending on which tools are sent, the request either fails with a 400 error or runs out of time during compilation.

Structured outputs on the Claude API compile these schemas, and four features interact there: optional parameters, union types, nested objects and the number of tools. Combined, they can make the compiled result disproportionately large. Going over the internal size limits returns `Schema is too complex for compilation.` A schema set that passes the explicit check (256 strict tools per request) yet compiles to something very large might reach the 180-second compilation timeout.

One fix serves both symptoms: reduce the schema's complexity. Some rules and limits differ on Claude 5.5 and earlier models.